A newsroom tool assembles a research digest by concatenating every message event that its agent emits. The developer treats that stream of messages as a complete copy of everything the agent wrote. He now plans to let the agent answer editors while slow archive searches are still running.

Async tools in Claude Managed Agents (beta, header `managed-agents-2026-04-01`) provide that behavior: the agent makes tool calls from short scripts that it writes, and it keeps working and responding while they run. One habit from older clients doesn't carry over, though. In a session with async tools, a client must not depend on getting an `agent.message` event for all of the agent's text.

Before turning on `async_tools` for new sessions, the developer should find each place where the digest code expects `agent.message` to carry every piece of text, and remove that dependence.